**When the error's index doesn't match your array**

The position in a Claude API thinking prefix check error, like `messages.1.content.0`, may fall below the real index in your messages. The error folds system-role messages and back-to-back same-role messages into the preceding message. If your history on a model such as `claude-opus-5-6` contains either, a manual repair of "bound to a different conversation" should delete all `thinking` and `redacted_thinking` blocks instead of starting at the reported spot. For a location that numbers each message individually, look at the `path` field in `input_transformations` entries.